A dairy cooperative's developer copied screenshot settings from a friend's project into her own agent, which updates milk-collection routes in a desktop program. The friend's screens had big buttons, while hers are dense tables, and she cannot tell whether the borrowed numbers suit them.

For computer use on Claude Sonnet 5, the ideal settings are found by running your own tests on your own use case. Known starting points exist: 1080p balanced performance and cost well in Anthropic's internal testing, and 720p or 1366×768 are lower-cost options with strong performance.

Resolution is one dial, and effort is another. The effort parameter trades intelligence against token spend, with levels `low`, `medium`, `high`, `xhigh` and `max`, and it defaults to `high` on Claude Sonnet 5. Experimenting with it can also help tune the model's behavior. She can replay the same route edits across resolution and effort combinations, comparing results and cost.